The App Attest flow in Claude for Foundation Models (a beta Swift package) has each installation prove, through Apple's service, that it is a genuine and unmodified build of the app you registered. On the app's first use of Claude on a device, it asks Anthropic for a challenge, attests the device with Apple's `DCAppAttestService`, and exchanges the verified attestation for an access token. That token is short-lived, and its usage is billed to your workspace. The package carries out all of this and requests a new token when one expires, leaving you no attestation code to write.